PCM audio at 32kHz and YUV420 video frames are the raw formats that a headless Zoom meeting bot on Linux can capture. The audio may be a mixed stream or separated per user, while the video frames are laid out in contiguous planar format. The Zoom plugin's `meeting-sdk/linux` skill (anthropics/knowledge-work-plugins) attributes these capture formats to the Zoom Meeting SDK for Linux.